On a genealogy site, one step turns a scanned census transcription into a short family story using Claude. A developer wrapping that step for monitoring wants to know what shape to expect in the timeline before building a dashboard on it.

When an Anthropic SDK call runs inside an application's own OpenTelemetry span (the record of one operation), three levels nest. The application span is outermost. The SDK span sits inside it, and the Claude API span sits inside the SDK span. In Python:

```python
from opentelemetry import trace

tracer = trace.get_tracer("my-service")

with tracer.start_as_current_span("write_family_story"):
    client.messages.create(
        model="claude-opus-5-6",
        max_tokens=1024,
        messages=[{"role": "user", "content": "Write a short family story"}],
    )
```

Reading inward, the developer should expect `write_family_story`, then the SDK's span, then the API span. The nesting comes from making the call inside the `with` block.